A `user.interrupt` event that carries the advisor thread's `session_thread_id` abandons an advisor consultation in Claude Managed Agents (beta). A consultation is the primary thread's mid-turn request for guidance from an advisor model, and it runs in its own thread. Abandoning it never fails the agent's turn: the agent gets a generic notice and continues. A consultation that fails on its own is handled the same way.